**How to sequence a branded healthcare consult app on Android**

Among the Android scenarios in the Meeting SDK skill of the Zoom plugin for Claude, the branded healthcare consult is the one written as a progression. The plugin is partner-built and lives in the anthropics/knowledge-work-plugins GitHub repository. The consult is the second of three high-level scenarios there; a field-service meeting embed comes first and a training/coaching session app comes third.

Two terms matter for the steps below. The default UI is the meeting interface supplied with the Meeting SDK, and custom UI is an interface that the app's developers build themselves.

1. **Begin on the default UI.** The plugin's stated reason for this starting point is reliability. The app is a branded one, yet its first meeting screen is still the default interface.
2. **Phase in custom UI.** Custom screens arrive gradually after that start. The scenario gives them two jobs: constrained controls and guided workflows.
3. **Enforce strict permission and foreground-service handling.** Permissions are the grants an Android app needs for protected features, and a foreground service is an Android service doing work that the user is aware of. The scenario asks for strict handling of both.

The first two items have an order, default before custom. The third is listed as a requirement of the consult app without being assigned to either phase.